Months of transcripts feed a single long-running thread in an oral-history project's agent. The developer has dug out the pre-upgrade Helm settings and means to apply them unchanged, on the theory that they worked fine before.

One value must change before anything else in a Kubernetes redeploy of an old self-hosted Claude Managed Agents release. The old chart limits the server to 4 GiB of memory, and under that limit a session with a thread larger than 512 MiB ends permanently.

To protect the project's session, she opens the old server values file and sets `server.resources.limits.memory` to the limit that the deployment runs now. That's `6Gi` unless someone changed it, in which case the changed figure is the one to copy. Stopping pods and deploying the old charts come after this edit.